One broken function in Leila's recipe-sharing site fires on nearly every page view, so the same error fills her logs hundreds of times. She has been pasting log lines into a spreadsheet and sorting them by hand to find out how many distinct problems she really has.

An automated debugging workflow with Claude takes over that sorting. It is a GitHub Action that runs daily and fetches the last 24 hours of CloudWatch logs with the AWS CLI. In the error processing step, Claude analyzes the logs, removes duplicates and identifies the unique errors. In the fix implementation step, Claude attempts to fix each error by modifying the appropriate code. These are attempts, so the workflow commits them and opens a pull request where Leila verifies the changes before merging. She should also limit the number of errors processed to stay within context windows.